A chemistry tutor generates worksheets with a Python script that uses ReportLab, a library for creating PDFs. She typed her formulas with small lowered digits copied from a character map, and in the finished worksheet each of those digits is a solid black box. Anthropic's `pdf` skill, in the anthropics/skills repository, warns about exactly this under the label IMPORTANT.

The rule is never to use Unicode subscript or superscript characters (₀₁₂₃₄₅₆₇₈₉, ⁰¹²³⁴⁵⁶⁷⁸⁹) in ReportLab PDFs. ReportLab's built-in fonts do not include glyphs for them, and the missing glyphs render as solid black boxes. The skill's replacement is ReportLab's XML markup inside `Paragraph` objects, with `<sub>` for lowered text and `<super>` for raised text. The tutor removes the special characters and writes the formula for water as `H<sub>2</sub>O`.